**Q: My understanding is that the Claude API lets me read my organization's external key configs either as a list or one at a time by ID. Is that right?**

Yes. The External Keys endpoints, part of the Claude API's beta organization endpoints, include two GET operations:

```
GET /v1/organizations/external_keys
GET /v1/organizations/external_keys/{external_key_id}
```

The first, List External Keys, lists the external key configs in the caller's organization. The second, Get External Key, retrieves a single config in the caller's organization, with the ID supplied in the `external_key_id` path segment. Use the list call to see which configs the organization has, and the get call when you already know which one you want.